**Caps already set: what a change review leaves alone**

Caps already set by linked organizations survive when a change to a live Linked billing app goes to Anthropic for review. An organization whose spend cap is above $50 USD keeps it, and an organization with no cap stays uncapped. The testing cap rules, which require a cap of $50 USD or less and forbid removing one, apply in the meantime. They end only on approval and continue after a **Not approved** result. Linked billing is part of the Claude Platform OAuth beta.